Four elements make up the report: an account of what each legal source provides, short quotations taken word for word, the act's in-force status, and a link leading to the complete text on the Aptus.AI platform. The language follows the user, with Italian, English and French available. This is the form that each answer takes from the Claude marketplace plugin Aptus.AI - NextOS.